"Always send every field" is the house style at a company building a monthly-parking renewal agent on `claude-sonnet-5-5`. Their serializer writes an empty list whenever no tab opened and nothing downloaded, and those requests get rejected.

The Claude API's browser use tool (`browser_toolset_20260801`) expresses silence through omission. Inside `browser_state`, the content block that reports tabs, `state_changes` lists a call's side effects, and `"state_changes": []` is refused. With no side effects, the key is dropped. With no tab state worth reporting, the whole block is dropped, except that a successful `new_tab`, `switch_tab`, `close_tab`, or `list_tabs` result always consists of exactly one such block.

Three placement rules also apply. The block belongs only in a `tool_result` that answers one of the browser toolset's member calls, it appears at most once per result, and it never accompanies `is_error: true`.